A trade association writer is preparing a members' newsletter on the e-bike industry. Readers keep asking what buyers now want and which rules are changing. The `/market-trends` slash command in the research-agent demo of Anthropic's anthropics/claude-agent-sdk-demos repository gives each of those topics its own part in a seven-part Trend Analysis Framework. Consumer/Business Behavior, the fourth part, covers shifting preferences, new use cases and changing expectations. Regulatory and Policy, the fifth part, covers new regulations, policy changes and compliance requirements. As its name shows, the behavior part takes in businesses as well as consumers. To start, he would enter `/market-trends e-bikes`, and both headings are already written into the prompt stored at `research-agent/.claude/commands/market-trends.md`.